`AuditEvent` is the Azure Key Vault log category that matters when a vault holds a customer-managed encryption key (CMEK) for Claude Platform or Claude Enterprise. The vault should have a diagnostic setting for this category before you begin the CMEK setup. If no such setting exists, the operations that Anthropic performs with your key leave no audit trail.